Margaret, a litigation partner, is asked by her associates to approve linking the firm's Everlaw database to Claude. Her cases are active, and she wants to read what is actually promised about using the connection on ongoing work before she decides.

The promise appears in Everlaw's listing in the Claude marketplace on claude.com. Its wording is: "Stay in control and move faster on live matters without risking confidentiality or defensibility." The sentence makes two positive claims, that users keep control and that they gain speed on live matters, and it says these come without risk to confidentiality or defensibility. Margaret should read this as the listing's own claim about the Everlaw integration. She can find the sentence at https://claude.com/marketplace/plugins/everlaw, the same page that carries the "Add to Claude" link.